**Q: Using Google Cloud's Agent Platform with Claude Desktop on 3P. I allowed `eu-aiplatform.googleapis.com` for the `eu` multi-region, following the usual pattern, and inference fails. Wrong host?**

Yes, the `<region>-` prefix pattern applies only to single regions. Claude Desktop on third-party (3P) picks the Agent Platform inference host like this:

| Region setting | Inference host |
| - | - |
| Single region | `<region>-aiplatform.googleapis.com` |
| `global` | `aiplatform.googleapis.com` |
| `eu` multi-region | `aiplatform.eu.rep.googleapis.com` |
| `us` multi-region | `aiplatform.us.rep.googleapis.com` |

For your setup, allow `aiplatform.eu.rep.googleapis.com` on the perimeter firewall. If `inferenceVertexBaseUrl` is set, its host replaces the one in the table, and that is the host to allow for inference.